# Decision guide: stopping Claude Tag versus deleting its data

For Claude Tag, Claude's Slack integration, "does Claude stop responding?" and "is stored data deleted?" are separate questions. Four actions show how the answers diverge.

| Action | Data deleted? | Claude stops? |
| :- | :- | :- |
| Turn off a Claude Tag setting | No | Yes, where it is off |
| Remove a member from the Claude organization | No | To that member |
| Adopt Zero Data Retention after pairing | No | Yes |
| **Remove this scope** on a channel | Yes | Not by itself |

**To pause and resume later,** use a switch. An Owner or Claude Tag admin can turn off **Enable Claude Tag in this workspace**, **Enable Claude Tag in this channel**, or **Respond in all channels** (or **Respond in channels**) on the **Slack** page. An Owner can turn off **Enable Claude Tag in Slack** for the organization, or direct messages. Switching back on resumes with the existing memory, routines, and sessions.

**To end one person's access,** remove them from the organization. Access ends within minutes, and their one-to-one direct-message routines are turned off. Their account link, direct-message conversations, and notes remain until the workspace is disconnected.

**If the organization adopts Zero Data Retention** or another restricted compliance configuration after pairing, Claude stops responding in Slack and new pairings are refused. Stored data stays until each workspace is disconnected.

**To wipe a channel,** an Owner removes its scope, the channel's Claude Tag settings. Claude stays in the channel and starts fresh when tagged, using access inherited from the workspace. That holds where the workspace's own setting is on, or where it has none and the **Slack** page's setting is on. Run `/remove @Claude` first to stop it too.